**The MCP Governance Working Group's first charter is dated May 2026, so its six-month goals came due around November 2026, right?**

No, the clock does not start at the initial charter of 2026-05-06. The horizons for the Model Context Protocol Governance Working Group's success criteria run from the charter approval date recorded in the charter's Changelog. The charter states the six-month horizon as "by 2027 Q2" and the twelve-month horizon as "by 2027 Q4", and those stated dates assume approval in November 2026. The Changelog itself records approval by Core Maintainers on 2026-10-11, so read the quarters as dates written on the November 2026 assumption, and take the recorded approval date as the starting point.